**Q: Once we get a judgment, I figure we can run `--release` in the claude-for-legal legal-hold skill right away. Any reason to wait?**

There may be. The litigation-legal plugin's legal-hold skill uses `--release` to close a hold, usually at matter close, but it first calls for confirming that the matter is truly over. That means it is not on appeal, it is not likely to reopen, and the statute of limitations has passed on related claims.

Timing matters because custodians, the people who were told to preserve material, may begin deleting it once the hold is released. The skill warns that release at the wrong time creates spoliation exposure, which is the risk of being blamed for lost or destroyed evidence.